**Haiku 5.5 refusals come straight back to my app**

*Every other model in our stack has a backup when it declines. Which model steps in for Claude Haiku 5.5, and should I name it or let the default pick?*

No model steps in. Server-side fallback is the Claude API feature that retries a declined request on another model through the `fallbacks` parameter, and it isn't available for Claude Haiku 5.5, which has no permitted fallback models.

Both forms of the parameter come up empty, in different ways. Sending `fallbacks: "default"` leaves the declined request declined. Sending an explicit list of models gets you a 400 error. If you want another model's answer after a Claude Haiku 5.5 refusal, your own code has to send the retry.